**The six steps of the openshell-policy design**

The openshell-policy design in anthropics/claude-quickstarts limits the network access of agents in NVIDIA OpenShell sandboxes in six steps:

1. A person signs the boundary, `ceiling.yaml`, with `agentpolicy ceiling sign`. Claude may draft it.
2. Agents start with `base.yaml` and an empty `policy.yaml`, and denials are captured.
3. `grow` first proves each candidate policy against base + ceiling.
4. A Claude reviewer (`review.mode: claude`) approves, narrows or rejects.
5. `shrink` revokes unused grants and `promote` seeds the next run. Each is proved and is a diff a person merges.
6. Production is frozen with `proposals: false`, `check` in CI and the dispatcher's proofs.